Who makes the new credential? During a move off a legacy workspace key on Claude Platform, the answer depends on the type selected. If the new Developer API key will act as a service account rather than as the developer, creating it is a request to an organization admin. That type is the service account key. Once the admin has created it, the developer deploys it, then disables and later deletes the workspace key.